**Proxy-only egress on the Claude apps gateway plus an internal telemetry collector: do I just add the collector to `NO_PROXY` like usual?**

Don't. Any `NO_PROXY` entry keeps proxy-only egress off in the Claude apps gateway, so an exclusion for the collector would cost you that setting.

Allow the collector in the proxy instead. The gateway sends telemetry exports for its `telemetry.forward_to` destinations through the proxy named in `HTTPS_PROXY`, so the proxy has to permit traffic to the collector. Listing a collector in `NO_PROXY` is the method for reaching it directly, bypassing the proxy, and it suits only deployments that aren't using proxy-only egress.